**Running code on an attachment in a Claude Desktop on 3P chat**

A user who wants Claude to process an attached data file with code, and not only read it, needs code execution in Chat. Claude Desktop on third-party (3P) provides this through a local sandbox that works on attachments and, when the chat belongs to a project, on files in that project's folders. It is available only while advanced file analysis is turned on.